**The Console equivalent of an Admin API activation**

An engineer who has scripted bucket registration for Enterprise Frontier Safeguards (beta) might wonder whether a colleague working in the Claude Console runs a different check on the customer-owned bucket. The request is identical. The Python SDK call below activates an External Storage, Anthropic's record of the bucket, and its Console counterpart is the **Test setup** button.

```python
client = anthropic.Anthropic()

storage = client.beta.organization.external_storage.activate(
    "estrg_01SDCCSbTxrXDpWc1phhtcfK"
)
```